**I'm pretty new to this. In the claude-cookbooks memory distillation example, I assumed a single helper agent reads the transcripts and cleans up the memory as it goes. Is that how work_request.md sets it up?**

No, the prompt splits the job between two predefined agents. In `managed_agents/example_data/memory_distill/prompts/work_request.md`, a Claude Managed Agents example in Anthropic's claude-cookbooks repository, the analyzer agent reads one transcript and adds what it learned to memory. The organizer agent tidies the whole memory, and it does so once the analyzers are done. The prompt puts it this way, with placeholders standing in for the two agents' names:

```
You have two predefined agents. "{analyzer_name}" reads one transcript and adds what it learned to memory. "{organizer_name}" tidies the whole memory once the analyzers are done.
```